**A pairing session on sync and async middleware in the Anthropic Python SDK**

Priya and Tomás maintain a tool that calls Claude with the synchronous `Anthropic` client, and Tomás is adding a worker built on `AsyncAnthropic`. Their existing middleware, a function that the SDK runs around each HTTP request, looks like this:

```python
from typing import Any

from anthropic import Anthropic, APIRequest, APIResponse, CallNext


def passthrough(request: APIRequest, call_next: CallNext) -> APIResponse[Any]:
    return call_next(request)
```

**Tomás:** I planned to give `passthrough` to the async client as it is.

**Priya:** That won't work. `AsyncAnthropic` accepts only async middleware. This one is a plain `def`, typed with `CallNext` and `APIResponse[Any]`, which is the synchronous shape.

**Tomás:** What has to change?

**Priya:** Declare the function with `async def`, put `await` in front of `call_next(request)`, and annotate it with `AsyncCallNext` and `AsyncAPIResponse`.

**Tomás:** The old one stays for the synchronous client, then. I also want two more middleware on one synchronous call. I wrote them as a list, like in the constructor.

**Priya:** The list form, `middleware=[first, second]`, is for creating the client. For a single request, pass them separately: `client.with_middleware(first, second)`.

**Tomás:** Do they run ahead of the ones that the client already has?

**Priya:** No. The method gives you a copy of the client in which the original middleware is first and yours is appended. That copy shares the HTTP client with the original, so leave it unclosed.